JavaScript-built pages are one reason to give Claude a real browser to work in. Another is a task that never leaves the web and requires doing things on the page, like filling in a form or following a series of links. Claude Platform covers both situations with the browser use tool, which lets Claude navigate, read, and interact with webpages in a browser operated by the developer's application.